After a user picks "Summary" in her report-writing app, Lucía isn't sure what to hand back to Claude. Her first attempt sent only the chosen word, keyed by the position of the question.

In the Claude Agent SDK, Claude's clarifying questions come as an `AskUserQuestion` call to the `canUseTool` callback, and the updated input that the callback returns needs two parts. The first is `questions`, the original questions array passed through, which is required for tool processing. The second is `answers`, an object in which each key is a question's `question` text and each value is the selected option's `label`.

In TypeScript:

```typescript
return {
  behavior: "allow",
  updatedInput: {
    questions: input.questions,
    answers: {
      "How should I format the output?": "Summary"
    }
  }
};
```

Lucía keys by the full question text, not by the short `header` or an index, and uses the option's `label`, not its `description`.